**Moving an agent off Claude Opus 4.6 or Claude Opus 4.8 to gain speed**

A self-hosted Claude Managed Agents agent on Claude Opus 4.6 gains nothing from the fast setting: it is accepted, yet the model runs at standard speed. On Claude Opus 4.8 the server refuses the setting outright, as the Claude API also does. With the `anthropic` provider or a gateway using the `anthropic-messages` format, the models for which the server accepts fast mode (`speed` set to `"fast"`) by default are Claude Opus 5, Claude Opus 5.5, and Claude Fable 5.2.